A `503` response with `registration_pending` as its `error_code` marks a half-finished upload in the Claude Plugins API. The files are stored, but the server did not complete registering the new version's skills with claude.ai, which is the step that makes them usable by members. The error is possible only for a plugin that is not pinned. A plugin becomes pinned when `served_version_id` is set, and uploads to a pinned plugin never return this error.